**Q: My Python executor for Claude's computer use tool is a bare function that fires each action instantly. How would you harden it?**

Add three things: validation, a pause and a log.

Confirm that an action is safe and valid before running it, for example by refusing a `left_click` outside the display. Wait briefly afterwards, since some applications need time to update their UI. Record each action for troubleshooting.

```python
import logging
import time

display_width, display_height = 1280, 720

def validate_action(action_type, params):
    if action_type == "left_click" and "coordinate" in params:
        x, y = params["coordinate"]
        if not (0 <= x < display_width and 0 <= y < display_height):
            return False, "Coordinates out of bounds"
    return True, None

def click_and_wait(x, y):
    click_at(x, y)
    time.sleep(0.5)

def log_action(action_type, params, result):
    logging.info(f"Action: {action_type}, Params: {params}, Result: {result}")
```

`click_at` stands for your own click routine.